**We just set up Claude Tag and haven't configured any network rules. I expected the sandbox to be fully offline, but it can reach a package registry. Is that a bug?**

That's the default behavior. A new environment's network access level starts at **Limited access**, so a fresh Claude Tag setup can reach a documented set of package registries and developer hosts before an admin has configured anything. The cloud environments documentation lists which hosts are covered. The environment's network access setting is one of the layers that Agent Proxy, the sandbox's network boundary, checks when deciding whether to forward a request. If you want something tighter, pin an environment with a stricter level, such as **No access**.